**Our service still sets a thinking token budget by hand. How do we get Claude to reason between tool calls in that mode, and which models allow it?**

Setting a budget means you're using manual extended thinking (`thinking: {"type": "enabled", "budget_tokens": N}`). To get interleaved thinking, where Claude reasons about each tool result before its next step, add the `interleaved-thinking-2025-05-14` beta header to the Claude API request. It works on four models:

- Claude Sonnet 4.6, where the header is deprecated
- Claude Opus 4.5
- Claude Sonnet 4.5
- Claude Haiku 4.5

Mind availability: Claude Opus 4.5 is deprecated on Anthropic-operated platforms, and Claude Sonnet 4.5 is retired except on Amazon Bedrock (`bedrock-runtime`). Claude Opus 4.6 is absent from the list because it interleaves only with adaptive thinking.